Permanently deleting object versions under `media/` in an Enterprise Frontier Safeguards (EFS) Amazon S3 bucket is the job of the media-erasure role, which lists that folder and does nothing more. Soft deletes, reads and writes in `slab/`, `media/` and `slab-manifest/`, plus reading `inventory/` reports, go through maintenance, which removes no versions. Writing retained data to `slab/` and `media/` uses ingest, and reading and listing those two and `slab-manifest/` uses read. Test objects in `verify/` (written, read, deleted), the bucket configuration and inventory report manifests fall to verify. The EFS Terraform file defines all five.